# Decision guide: sending a message after a stop with async tools

With async tools in Claude Managed Agents (beta, `managed-agents-2026-04-01`), the agent's scripts make its tool calls, and a turn can stop while those scripts are open. Before you send a `user.message` to the primary thread, identify the stop. Several stops are `exhausted` errors: `session.error` events whose `retry_status` has the type `exhausted` (`retryStatus` in Java and PHP, `RetryStatus` in C# and Go). Some `exhausted` errors end the scripts outright and don't count as stops.

**The budget.** Your message gets a 400 error. New calls from scripts fail and have no event. A message accepted just before the cap waits at least until you raise or remove the budget.

**A refusal.** Your message leaves the scripts open, and the agent can read it before they end. New calls fail without events until the agent produces a response that isn't a refusal.

**A `billing_error`, `tool_use_limit_reached_error`, `compaction_limit_reached_error`, or another `exhausted` error from a model request.** New calls can run. Your message leaves scripts open and can be read before they finish. After a `billing_error`, the `auto` permission policy can deny a call because of that error.

**Another `exhausted` error from outside a model request.** New calls can run, but your message ends scripts. It does so only if it arrives before the thread goes idle, and a script that waits only on your answer stays open. The rule doesn't cover an error that comes as a thread starts to run again.

Subagent threads differ. After any stop except the budget, the next message to a subagent's thread ends its scripts. That message must also come before the thread goes idle, and a script waiting only on you is spared.